Kofi's firm serves dozens of retailers, some with a single shop and one with five. He dreads juggling a separate sign-in for each client, and he also fears that a multi-shop client's sales would be lumped together.

The Numbers Game – Square plugin for Claude is built for accounting firms with many clients, and it addresses both concerns. One Numbers Game login covers every client that the firm connects. At the same time, each Square location is kept separate. Kofi would use the single login for all the retailers his firm has connected, and the five-shop client's locations would stay distinct from one another when he books their Square point-of-sale activity into QuickBooks Online or Xero.